`expected_last_heartbeat` is an optional string query parameter of Record Heartbeat (`POST /v1/environments/{environment_id}/work/{work_id}/heartbeat`), the beta Claude API endpoint that maintains the lease on a self-hosted environment work item. It makes the update conditional, a technique known as optimistic concurrency. The caller states the `last_heartbeat` value it expects, and the endpoint returns 412 Precondition Failed if the actual value doesn't match. One exception applies: the server does not compare the value when the work item is `stopping` or `stopped`.